Sign-up from your connector, part of the Signing in with Claude beta, puts a **Continue with Claude** dialog box in front of people who add your connector in Claude. Its connector review requests have two known obstacles. The first is a change to your OAuth app that starts a review of the app, which cancels an open request. The second is a data setting on your Claude Console organization, such as zero data retention, HIPAA readiness, or a customer-managed encryption key, which keeps you from submitting connectors in the Console. As a beta, the feature's behavior can change.